Priya maintains a logistics backend and runs Claude Code through her company's Amazon Bedrock account. She has been guessing how much room her tools take up by eyeballing the length of their definitions, and she wants an actual figure for each group of tools.

Claude Code's `/context` command reports that figure. On Amazon Bedrock, Claude Code gets the count by sending the tool schemas, which are the definitions of each tool, to the Amazon Bedrock count-tokens API, one count for each tool group. She types this at the Claude Code prompt:

```text
/context
```

The numbers depend on Bedrock accepting that request. Claude Code versions before v2.1.196 sent schemas containing fields the count-tokens API refused, so every group read 0 tokens. Priya should run v2.1.196 or later.